**Q: What is the notify-templates skill, and where does it come from?**

It belongs to StockPilot, an inventory-management agent for an outdoor-gear retailer used in the Code with Claude 2026 workshop W5, "Compose multi-agent systems with Skills and MCP". The file sits in the anthropics/cwc-workshops GitHub repository at `agent-decomposition/.claude/skills/notify-templates/SKILL.md`. It supplies fixed-format templates for three kinds of message: Slack alerts, supplier emails and escalations. Its description also states when to load it:

```
name: notify-templates
description: Fixed-format templates for Slack alerts, supplier emails, and escalations. Load this whenever the task is "notify", "alert", "email", or "tell ops".
```

The workshop's README marks these as workshop materials that are not maintained and not accepting contributions.